**`permission_policy` in a Managed Agents agent object**

`permission_policy` is the field that holds the permission policy for tool execution in the agent object returned by the Claude API's Create Agent endpoint (`POST /v1/agents`, beta header `managed-agents-2026-04-01`). Its value is one of three types: `BetaManagedAgentsAlwaysAllowPolicy`, `BetaManagedAgentsAlwaysAskPolicy` or `BetaManagedAgentsAutoPolicy`. Tools in the `agent_toolset_20260401` toolset, tools in an `mcp_toolset` (tools from a Model Context Protocol server) and custom tools all use this same set. On a custom tool the field is optional, and its absence means `always_allow`.